A chess academy is adding post-game commentary for its students and has picked Claude Fable 5.2 for the job. The lead developer would prefer that Anthropic keep no copies of the games and comments, and the academy already runs its own cloud account.

Enterprise Frontier Safeguards (EFS), in beta on Claude Platform, matches that wish. EFS is Zero Data Retention (ZDR) for eligible organizations that use Claude's most capable models, and Claude Fable 5.2 is one of them. Anthropic doesn't retain the prompts or the responses. Sealed Safety Data, meaning prompts, responses, and model reasoning encrypted in Anthropic's format, is written to a bucket that the academy owns. The bucket is required, and so is eligibility: Anthropic confirms that the organization qualifies, and an Organization Admin then accepts the terms on the Programs page of the Claude Console.